**`client_id` and `scope` carry different client IDs**

`client_id` and `scope` are two fields in the Microsoft Entra token request of an Azure Kubernetes Service (AKS) pod federating to the Claude API. `client_id` identifies the caller: the managed identity, read from `AZURE_CLIENT_ID`, which the workload identity webhook injects. `scope` identifies the token's audience, using the client ID of the audience app registration (`<APP_ID>`). Do not substitute one ID for the other. In Python, the two form entries look like this:

```python
"client_id": os.environ["AZURE_CLIENT_ID"],
"scope": "api://<APP_ID>/.default",
```